**Code review: tracing options on an Anthropic Java client**

The pull request adds OpenTelemetry settings to a service that calls the Claude API with the Anthropic Java SDK. It hands the client a specific tracer provider (the object that creates spans) and selects the `CONTENT` content mode. The submitted code:

```java
import com.anthropic.core.opentelemetry.OpenTelemetryContentMode;
import com.anthropic.core.opentelemetry.OpenTelemetryOptions;

var envOptions = OpenTelemetryOptions.fromEnv();
var client = AnthropicOkHttpClient.builder()
    .fromEnv()
    .openTelemetry(envOptions.toBuilder()
        .tracerProvider(tracerProvider)
        .traces(envOptions.traces().toBuilder()
            .contentMode(OpenTelemetryContentMode.CONTENT)
            .build())
        .build())
    .build();
var quietClient = AnthropicOkHttpClient.builder().fromEnv().openTelemetry(false).build();
```

**Starting point: approved.** The options derive from `OpenTelemetryOptions.fromEnv()`, which is the way to retain the values that `fromEnv()` picked up while overriding a few of them in code.

**Nesting: approved.** The provider is set on the outer options with `.tracerProvider(...)`. The content mode belongs to the inner traces options, so the author copies `envOptions.traces()` with its own `toBuilder()`, sets `.contentMode(OpenTelemetryContentMode.CONTENT)`, and passes the built result to `.traces(...)`. Each of the three builders has its own `.build()`.

**Imports: approved.** Both OpenTelemetry classes come from `com.anthropic.core.opentelemetry`, as does `OpenTelemetryRequestOptions`. If a later change adds per-call settings, note that `RequestOptions` is imported from `com.anthropic.core` instead.

**Second client: approved.** The author wanted a background job's calls left out of the traces. Passing `false` to `.openTelemetry(...)` disables tracing for that one client, so the job should use `quietClient` and everything else should use `client`.